# Briefing: how the plugin-dev toolkit closes its MCP server types reference

The plugin-dev toolkit in anthropics/claude-plugins-official offers seven skills for building Claude Code plugins. One of them, mcp-integration, covers Model Context Protocol (MCP) servers, and its server types reference ends with security advice and a summary of which type to choose.

## Type follows use case

| Use case | Recommended type |
|---|---|
| Real-time bidirectional communication | WebSocket |
| REST APIs with token auth | HTTP |
| Hosted services with OAuth | SSE (Server-Sent Events) |
| Local, custom or NPM-packaged servers | stdio (standard input/output) |

The reference's conclusion is that the use case decides the type. It adds that developers should test thoroughly and handle errors gracefully for a robust MCP integration.

## Three security headings

Security considerations appear under three headings. "Stdio Security" concerns servers that run as local child processes. "Network Security" concerns connections made over the network. "Token Management" concerns the credentials that a plugin uses with its servers.

## Ongoing token work

Several token management items describe work that continues after a configuration file is written. The reference asks plugin developers to rotate their tokens on a regular basis, without naming an interval. It asks them to implement token refresh. It also asks them to document the required scopes, meaning the permissions that a token must carry. A developer who picks HTTP for a REST API with token auth would therefore plan for rotation, refresh and a written list of scopes.